System prompt text that requests an opening line, brief updates, and a closing recap from Claude Fable 5.2 belongs in products where a human is directly in the loop. Pairing it with the harness silence reminder, a turn-scoped system message (beta) appended after several tool-calling steps with nothing to read, raises the number of interactive updates. The pairing does not produce a message after every call. The model will still run several tool calls in sequence between one update and the next.